Jobs in a used-sailboat research service wait in a queue, sometimes for a quarter of an hour. When a worker finally picks up a turn that Claude left unfinished with `pause_turn`, its attempt to resume fails with a 404.

The service uses message threads, a Messages API beta (header `message-threads-2026-08-12` on every request) that holds a conversation on the server. A thread is best-effort and expires 5 minutes after its last request. The usual resume, a continue request from the paused response's `id` with `"messages": []`, then returns `thread_not_found`.

Recover with a replay: send the full conversation from your own copy in a new request with `system`, `tools` and `"thread": {"type": "create"}`. The paused response belongs in that conversation, so save it when it arrives. Don't add a new `user` message while the turn is paused.